Two files go into each session of a climbing gym's membership analyzer. The developer can predict where the check-in log ends up, but the location of the pricing file looks like a string of random characters.

The difference comes from `mount_path`, the optional field on a file resource in Claude Managed Agents (beta). When it is set, the file goes to that path under `/mnt/session/uploads/`. When it is omitted, the file is placed at `/mnt/session/uploads/<file_id>`. In the Python SDK, the two entries look like this:

```python
resources = [
    {"type": "file", "file_id": "file_abc123", "mount_path": "/checkins.csv"},
    {"type": "file", "file_id": "file_def456"},
]
```

The first lands at `/mnt/session/uploads/checkins.csv`, and the second at a path named after a file ID. Adding `"mount_path": "/pricing.json"` gives the pricing file a readable location. If the field is left out, the uploaded file should have a descriptive name so the agent can identify it.